Six months into his first backend job, Oluwaseun is adding a login feature and has been shown several possible designs by Claude Code. He cannot tell which one to choose and is afraid of picking badly.

He has reached Phase 4 of the `/feature-dev` workflow in the Feature Development Plugin (feature-dev), where the `code-architect` agent designs architectures and the user chooses among options. The plugin's README, in Anthropic's claude-plugins-official repository, covers the case where the options feel overwhelming. Its first advice is to trust the recommendation, because it is based on analysis of the codebase. If he is still unsure, he can ask for more explanation. When doubt remains, the README says to pick the pragmatic option. His choice matters because Phase 5 implements the chosen architecture, and it starts only after he approves.